**The one isolation choice Claude Code can enforce for an administrator**

An administrator who wants Claude Code to apply isolation on developers' machines by its own means has a single option; containers and VMs depend on outside tools for enforcement. The policy travels through managed settings, either in an MDM-managed file or as server-managed settings from claude.ai, and an example sandbox policy serves as a base. What gets delivered is the set of `sandbox` keys, which configure the built-in Bash sandbox. That sandbox covers shell commands, leaves MCP servers and hooks on the host, and is unavailable on native Windows.